An administrator at an architecture firm runs a server that gives an AI assistant a set of actions and a folder of project briefs. Both change during the day: new actions get added and briefs get edited. His homemade fix has the client ask for everything again on a timer, in case something is different.

The Model Context Protocol (MCP) defines notifications for both events. A Tool List Changed Notification is sent when the available tools change, which covers a newly added action. A Resource Updated Notification is sent when resources are modified, which covers an edited brief offered as a resource. Each is a one-way message that informs about the event and needs no response. He should confirm that his transport carries them, since some, like the streamable HTTP transport, limit which message types can flow in which directions.